Read-only mode in Claude Tag narrows manual editing without ending it. While the mode is on, claude.ai and Slack refuse some changes and accept others, and an accepted change can replace a value written earlier through the Claude Tag API, because the later change wins. Reply mode (`reply_mode`) is one such case, since people can still change it by hand. With the mode off, people can replace any Claude Tag setting or Bundle attachment. The Claude Tag API is in beta and available to Claude Enterprise organizations only.